**Q: My understanding is that the Google Docs plugin for Claude only handles plain paragraphs, and anything with tables or images is off limits. Right?**

That belief is mistaken. According to the Google Docs listing in the Claude marketplace, once Google Docs is connected, Claude can work with tables, images, headers, and tabs, as well as the written content. On the text side, the listing says Claude can summarize a document, rewrite existing sections, add new sections, and fix formatting. A report that contains a table, a few images, and headers is therefore within the scope that the listing describes. Claude works on documents you link to, so you would link to that report before asking for changes.